A browser task in Claude Code may pause partway through with a request that you sign in or complete a CAPTCHA yourself. That pause is expected: login pages and CAPTCHAs are handed to the user for manual handling. The window is in view, since the actions run visibly in Chrome and in real time. This is how Claude Code's Chrome integration, built on the Claude in Chrome browser extension, operates.